**A dream ID from last week's logs no longer appears when I list dreams in Claude Managed Agents. Has it been deleted?**

Check whether someone archived it. Dreams, the research preview jobs that rebuild a memory store from past sessions, are left out of default list responses once archived, but an archived dream can still be read by its ID.

With the Python SDK you can fetch it directly, or ask the list call to include archived dreams by setting `include_archived` to true:

```python
dream = client.beta.dreams.retrieve(dream_id)  # the drm_... ID from your logs

for listed_dream in client.beta.dreams.list(include_archived=True):
    print(listed_dream.id, listed_dream.status)
```

Other SDKs spell the option differently: `includeArchived` in Java and PHP, and `IncludeArchived` in C# and Go.